Monday morning, the agent that writes tests for a gym membership app is sitting still with work left over. It used up its $25.00 allowance and is paused at `budget_reached`. The developer considers opening a fresh session and explaining the job again.

The paused session can continue instead. In Claude Managed Agents (beta header `managed-agents-2026-04-01`), `budget_reached` is the pause at the session budget, a hard cap on list-priced spending. An accepted budget update resumes the paused work.

```bash
curl -X POST https://api.anthropic.com/v1/sessions/$SESSION_ID \
  -H "Content-Type: application/json" \
  -H "x-api-key: $ANTHROPIC_API_KEY" \
  -H "anthropic-version: 2026-10-21" \
  -H "anthropic-beta: managed-agents-2026-04-01" \
  -d '{ "budget": { "type": "limit", "max_list_cost": { "amount": "4000", "currency": "USD" } } }'
```

`amount` is a string of cents in USD, so `"4000"` sets the cap at $40.00. The updated cap has to be greater than the list cost consumed so far.